**Seeing gateway spend in dollars**

"$271.40 / $500.00 spent this month" is the changelog's example of how Claude Code reports the Claude apps gateway spend limit from version 2.1.284 on. The figures show up in two places, the `/usage` command and the status line, provided the gateway itself is on 2.1.284 or a newer version. Alongside this display, the release added `used_usd`, `limit_usd` and `period` to the status line's `rate_limits.spend_limit`.